**I like the idea of an agent with shell access, but I want my users to okay each command first. Is there a working example of that kind of UI for Claude Managed Agents?**

Look at the assistant-ui quickstart for Claude Managed Agents (beta). In that app, every bash command renders an Allow/Deny gate inline in the chat before the command runs, so the user gets to accept or reject it there.

The quickstart is a spreadsheet analyst built from assistant-ui primitives. A managed session runs the agent loop server-side and executes tools in a sandbox, while assistant-ui renders the chat. The code is in `managed-agents/assistant-ui` in the `anthropics/claude-quickstarts` GitHub repository.